A student building a study-group app for a university course has a "Join Session" button that does nothing yet. He needs to know the steps, in order, that take a classmate from the click into the call.

The Next.js App Router example in the Zoom plugin, a partner-built Claude plugin in Anthropic's knowledge-work-plugins repository, joins a Zoom Video SDK session in three steps. The client POSTs the topic and role to `/api/signature`, passes the returned signature (a server-signed JWT) to `client.join`, and gets the media stream after joining:

```tsx
const res = await fetch('/api/signature', {
  method: 'POST',
  headers: { 'Content-Type': 'application/json' },
  body: JSON.stringify({ topic, role: 1 }),
});
const { signature } = await res.json();

await client.join(topic, signature, userName);
const mediaStream = client.getMediaStream();
```

Here `client` is the initialized SDK client. The example then stores the stream and marks the user as joined.